After bulk-deleting hundreds of finished conversations, the developer of a map-tile processing agent expects her Kubernetes storage to shrink. The graph barely moves.

Deleting a session through the API of self-hosted Claude Managed Agents removes the session and its history from your database. On Kubernetes, however, the session's `/workspace` volume can stay after the delete, so freeing those volumes is a separate job.

Other things also outlast the delete:

- Copies in database backups
- Logs and traces already exported elsewhere
- Whatever the agent wrote to a memory store
- The session's ID, which the server keeps
- The server's record of each model reply, kept for 45 days by default; it holds IDs and, with single sign-on, people's identifiers, but no conversation content

A full cleanup routine has to treat backups, exports, memory stores, and volumes as places of their own.